# Worked example: troubleshooting a new Entra registration for the Claude Office add-in

An admin registers the organization's own Entra (Azure AD) app for the Claude Office add-in, following the Entra app guide in Anthropic's `claude-for-msft-365-install` plugin. Three problems appear during testing.

**First attempt: `AADSTS50011`.** This code signals a redirect URI mismatch. Under *Authentication*, the admin confirms that both required URIs are present:

```
brk-multihub://pivot.claude.ai
https://pivot.claude.ai/msal-redirect.html
```

Neither is missing, which leaves the other cause, the wrong platform. One URI sits under Web, so the admin adds it under Single-page application (SPA), where both must be.

**Second attempt: `AADSTS65001`.** Entra now reports that consent is required. The error can mean that *Grant admin consent* was never clicked, but this admin did click it. Afterward, however, the admin added the delegated Microsoft Graph permission `Calendars.Read`. A permission added after consent requires a re-grant, so the admin returns to *API permissions* and grants admin consent again.

**Third attempt: `Tag: 9n156`.** A user on Outlook for Mac sees this tag, which indicates that the host's auth broker can't complete. The admin first verifies that the app is registered in the right cloud for the account, and it is. In that situation the next place to check is Conditional Access. There the admin finds the deprecated *Require approved client app* grant, which blocks nested app authentication (NAA).

To examine the failed sign-in, the admin copies the Correlation Id from the user's `Tag: 9n156` dialog. That identifier resolves in the organization's own Entra sign-in logs rather than Anthropic's, so the admin searches for it there.